**`_load_journal` and journal failure handling**

`_load_journal` reads the JSON journal of saved subagent results in Anthropic's Python orchestration-mode example for the Claude API. An unreadable file (`OSError`) or corrupt contents (`json.JSONDecodeError`) load as an empty dict. The companion function `journaled` is equally tolerant when saving: a failed write is only logged to stderr, and the computed result is still returned.

```python
def _load_journal() -> dict:
    try:
        with open(JOURNAL_PATH) as file:
            return json.load(file) or {}
    except (OSError, json.JSONDecodeError):
        return {}
```